**What token to give add-in users on a LiteLLM gateway**

Users of the Claude for M365 add-ins on the LLM gateway path need a token from IT. On LiteLLM, that token should be issued per person or per team, from a proxy that has a database connected. Its owner must not be a proxy admin user, because ownership by such a user lets the token reach LiteLLM's admin endpoints. An extension attribute is also the wrong place to store it. The LiteLLM feature that issues these tokens is virtual keys.